**The environment selector disappeared after the first message**

Once the first message of a new Claude Code cloud session has been sent at claude.ai/code, the environment selector is no longer shown. The cloud environment's settings remain editable mid-session, provided the session belongs to you. Look at the top for the session title, click the **⋯** menu that follows it, and choose **Edit environment**.